`encrypted_content` is a field on each result returned by the Claude API's web search tool. The API decrypts it in later requests to restore the search results in Claude's context. Continuing a conversation that contains search results therefore requires sending the assistant's content blocks back exactly as they were received, with every result's `encrypted_content` intact. A request in which the field is missing or modified fails with a 400 validation error.